Halfway through a long travel itinerary, the reply in Sofia's planning app stops. Her workaround has been to send "please continue" as another user message. The app uses a message thread, the Anthropic Python SDK beta feature that keeps a conversation on the server, with `resumption` enabled and the `resumption-2026-10-08` beta.

In that setup a reply can stop before it is complete, and the way to resume it is a `send()` call with no messages:

```python
rest = thread.send()
```

If the stop happened inside `thread.tool_runner()`, which runs the tool loop over the thread, Sofia calls `thread.tool_runner()` again instead.

One kind of runner is excluded. A runner from `client.beta.messages.tool_runner()` doesn't expose its thread, so it can't be resumed this way. Resuming a tool loop by hand therefore calls for the thread's own runner.